Two teammates on a marathon-training app each built an agent called "Researcher", one for shoes and one for race calendars. A third teammate, wanting the lead agent to clone itself, made an agent literally named `self`. All three are about to join one team.

The roster of a Claude Managed Agents multiagent session (beta), the list of agents a coordinator can spawn, has naming rules. Names must be unique across the roster, so the pair become "Shoe researcher" and "Race researcher". No agent should be named `self`. Copies of the coordinator come from a special entry, allowed at most once, shown here for the Python SDK's `client.beta.agents.create()`:

```python
multiagent={"type": "multiagent_20261001",
            "subagents": {"type": "enabled",
                          "predefined_agents": [shoes.id, races.id, {"type": "self"}]}}
```

The coordinator sees that entry under its own name. If it is called "Training lead", its `system` prompt can refer to copies as "Training lead".